**The cache broke right after a new tool appeared**

Ten turns into a cached Claude API conversation, the application inserts a reporting tool at the front of the tools array, and the prompt cache breaks. Prepending the tool is the likely culprit. To avoid the late edit, include the reporting tool in the very first request and leave it to tool search to load it inline. The declaration that makes this work is `defer_loading: true`.